# Prompt Review: Two Openings Written for Claude

The review below applies the "clear and direct" technique from the Claude Academy course "Claude with Amazon Bedrock" to two draft prompts.

## Draft 1

```
I need to know about those things people put on their roofs that use sun - those solar panel things, I think they're called
```

**Finding: not clear.** A clear prompt opens with a straightforward statement of Claude's task, says exactly what is wanted without beating around the bush, and uses simple language that anyone can understand. This draft circles its subject before naming it and never says what Claude should produce.

**Suggested change:**

```
Write three paragraphs about how solar panels work.
```

The new line names the topic plainly and specifies the output, three paragraphs.

## Draft 2

```
I was reading about renewable energy and geothermal energy sounds neat. What countries use it?
```

**Finding: not direct.** Directness is a matter of how the request is structured. The rule has two parts: give instructions instead of asking questions, and start with a direct action verb such as "Write," "Create," or "Generate." This draft begins with personal background and ends in a question.

**Suggested change:**

```
Identify three countries that use geothermal energy. Include generation stats for each.
```

The revision opens with the verb "Identify," fixes the number of countries at three, and adds a second instruction that asks for generation stats for each one.